An admin on a Claude Team or Enterprise plan who wants to know what to do next for their organization can find that on one page. The organization's next steps are collected there, so a single view shows them together. Anthropic calls this page Home, and it is part of organization settings, where it serves the admins of Team and Enterprise organizations.